For a teammate who needs to rework screens in a shared Claude Design prototype, rather than only look or leave feedback, choose "Can edit" when sharing. That access allows altering the design and placing notes on the canvas. Sending a comment to Claude so that Claude treats it as a request is available to editors in your own organization, so a designer on your team with edit access can ask Claude for a change from a comment.